AppleScript error `-600` ("Application isn't running") and LaunchServices errors `-10822` and `-54` are what `open`, `osascript` and other URL-opening or app-scripting commands produce inside the macOS sandbox of Anthropic Sandbox Runtime (srt) when Apple Events and Launch Services open requests are not allowed. The boolean `allowAppleEvents`, false by default, permits those requests. According to the README, the price is code-execution isolation, since `open` can start applications without prompting the user and whatever it starts escapes the sandbox's filesystem and network restrictions. Per-app TCC automation consent from the user is a further gate on scripting apps that are already running.